**Q: We turned tasks off in Claude Desktop, yet a developer says Claude made a live artifact in a Code session. How's that possible, and can I stop it?**

It's expected behavior from Claude Desktop v20.10192.0 (2026-12-29). Live artifacts are web pages that Claude saves. For third-party (3P) deployments, that release added them to Code sessions on the user's computer, including in organizations that had turned tasks off. In those sessions Claude could find live artifacts, change them, and make new ones.

Disabling tasks therefore didn't keep them out. The setting that did was `liveArtifactsEnabled`, and setting it to `false` turned them off.